**Q: We don't use Conditional Access, and our users will tap "Continue with Microsoft" anyway. We can skip the Entra admin consent for Claude for Intune, right?**

No. Admin consent is required for every organization that uses Claude for Intune, the managed Claude app for iPhone and iPad on the Enterprise plan, and it must be in place before employees can sign in. An employee signing in with "Continue with Microsoft" does not grant it. An admin in your Microsoft Entra tenant has to.

The consent does two things. It approves the permission that Claude for Intune uses to work with Microsoft Intune app protection, and it registers the app in your tenant so that it can be selected in a Conditional Access policy.